In the `design-handoff` skill of Anthropic's design plugin (GitHub repository anthropics/knowledge-work-plugins), "Interaction Specifications" is one of the areas that a developer handoff should include. The skill lists four items there: click/tap behavior, hover states, transitions and animations, and gesture support. Transitions and animations are to be given with their duration and easing. The gestures it names are swipe, pinch and long-press.